**Q: If I write a `models.settings` entry for a model the server already knows, does my entry wipe out its built-in definition? This is self-hosted Claude Managed Agents.**

No. For a model that's already in the server's built-in catalog, your entry changes only the fields it contains, and any field you omit keeps its built-in value. An entry that sets just `max_tokens`, for example, leaves that model's effort and thinking fields as they were. The same setting has a second use: an entry under a model ID that isn't in the catalog adds that model. Added models can have required fields, such as `fast_supported`, so they may need more than a one-line entry. `models.settings` is keyed by model ID and lives only in the YAML settings file.